**For the Vertex workforce OIDC issuer in Claude Desktop, I paste the whole discovery link, the one ending in openid-configuration, right?**

Not quite. In Claude Desktop on 3P, `inferenceVertexWorkforceOidc` (since 1.10628.0) is the object that describes your OpenID Connect identity provider for Vertex sign-in. Its `issuer` attribute takes an HTTPS issuer with OIDC discovery, entered as the discovery URL without `/.well-known/openid-configuration`. Check the `issuer` value inside the discovery document too: if it ends with a slash, end yours with a slash.

The alternative is to leave `issuer` out and supply both HTTPS endpoints, which the app uses when no issuer is set:

```json
{
  "clientId": "<client-id>",
  "authorizationUrl": "https://idp.example.com/authorize",
  "tokenUrl": "https://idp.example.com/token"
}
```